`$client->beta->sessions->create` starts a Claude Managed Agents session in the PHP SDK. For a session with a mounted file, the call below passes four named arguments: `agent`, `environmentID`, `asyncTools` and `resources`. The first two take the IDs of an agent and an environment that already exist, `asyncTools` is set to `['type' => 'enabled']`, and `resources` holds the file mount. PHP SDK 1.0.0 or later is needed.

```php
use Anthropic\Beta\Sessions\BetaManagedAgentsFileResourceParams;

$session = $client->beta->sessions->create(
    agent: $agent->id,
    environmentID: $environment->id,
    asyncTools: ['type' => 'enabled'],
    resources: [
        BetaManagedAgentsFileResourceParams::with(
            fileID: $file->id,
            mountPath: '/data.csv',
        ),
    ],
);
```